**Finding a list of Conference Room Connector endpoints**

A developer who wants to know which endpoints the Zoom Conference Room Connector (CRC) API offers can find an inventory inside the Zoom plugin for Claude. That inventory says it reproduces what the official Zoom API Hub OpenAPI document lists for the CRC product area, and it presents itself as authoritative on that basis. In Anthropic's GitHub repository knowledge-work-plugins, its full path is:

```
partner-built/zoom-plugin/skills/rest-api/references/crc.md
```